A junior developer at a wedding-planning startup has just edited the Android build file to fix a missing-class error in the company's video consultation app. She asks a colleague what to run next to see whether the change worked.

The error was `ZoomVideoSDKDelegate not found`, an Android compile error in Zoom Video SDK Flutter apps. The Flutter troubleshooting guide in the Zoom plugin for Claude, part of Anthropic's knowledge-work-plugins repository, gives a fix in two parts. Her edit was the first: adding the Zoom Video SDK Android dependencies in the host app module, `android/app/build.gradle.kts` or its Gradle Groovy equivalent. The second is to rebuild with three commands:

```bash
flutter clean
flutter pub get
flutter build apk --debug
```

They clean the project, fetch its packages and build a debug Android package. This matches the guide's broader advice to rebuild clean when plugin or native versions change.